`egressProxyUrl` and `egressProxyPacUrl` are the proxy keys of Claude Desktop on 3P (third-party). The app shows `egressProxyUrl` as "Proxy server URL" and `egressProxyPacUrl` as "Proxy auto-config (PAC) URL". Both are managed-configuration keys in the Connection category. Neither one carries the Admin Console badge in the configuration reference, although most Connection keys do. That badge marks an additional kind of deployment that a key also works with.